Before Claude Code can create a git worktree (an isolated checkout on its own branch for a session), it has to have all the git objects required by the commit the worktree starts from. When some of those objects can't be fetched, creation fails. To recover, find the sentence in the error that ends with `try again` and carry out its step. Stay in the shell where you did so, then run `claude --worktree`, or launch `claude` and repeat the request. You can recognize this failure by the words `This repository is a partial clone` in the error text.